**Claude's functional design choices**

Claude can sometimes opt for more functional design choices when it produces a webpage or similar output. Examples are standard fonts, default colors and adequate spacing. This happens some of the time, not always. A person who wants more varied results can try different prompting techniques, such as referencing a quality benchmark, framing Claude as a domain expert, or stating what to avoid.